**A retry that isn't your script's fault**

Elena spent an afternoon reviewing her runner-launch script for a bug, because one session had been requested twice. The script is the `spawn-runner` hook that the orchestrator runs in her manufacturing firm's Claude Code self-hosted environment (public beta on Team and Enterprise plans).

Her log held the answer: `CLAUDE_RUNNER_SPAWN_REASON`, supplied with Claude Code v2.1.318 or later on the orchestrator, was `server_retry`. This value means Anthropic gave up on the previous request, or on starting the session on its runner, and is retrying. The hook didn't fail.

For a single request there is nothing to do, so Elena leaves the hook alone and lets it start the runner. If `server_retry` keeps appearing, whether on one session or across many, the right step is to report it to her Anthropic account team.